People who changed jobs often still have their previous employer's email address on record, so an email domain is a poor link between a rep action and a CRM account. For that reason Claude prefers the company `domain` field and turns to the `contactEmail` domain solely where `domain` is null, marking the result as a weak match. Every domain is first put in lowercase with scheme, `www.` and path removed, and free-mail domains are discarded. These are the matching rules for path A in the Common Room plugin's roi-attribution skill.